In Section 5.5, the NIH/FDA protocol template in Anthropic's Clinical Trial Protocol skill asks for the specific strategies that will be used to recruit and retain historically under-represented populations. These strategies serve two ends: meeting the target sample size and conforming with the NIH Policy on Inclusion of Women and Minorities as Participants in Research Involving Human Subjects. The protocol should include the number of women and minorities expected to be recruited, or provide justification on the rare occasions when women and/or minorities will not be recruited.